**Bash versus MCP in Claude Managed Agents confuses me. Both seem to let the agent "do things." When is each one used?**

They answer two separate needs. Bash is the built-in tool for shell commands, and those commands run in the sandbox, which is either an Anthropic-managed cloud sandbox or a self-hosted one on your infrastructure. Running a script or a test suite is a Bash job.

MCP servers are how Claude Managed Agents (in beta) connects to external tool providers. When Claude needs a tool that an outside provider supplies, an MCP server is the link. You list MCP servers when you define the agent, alongside its model, system prompt, tools, and skills, and then reference that agent by ID across sessions.